**Q: Our brand is "bold and warm." My understanding is that under the `/brand-review` skill we'd still keep some boldness in an outage notice and just lean harder on warmth. Correct?**

Correct. The tone adaptation rule in the brand-review skill, part of Anthropic's Marketing plugin, holds that voice attributes remain fixed and that tone dials them up or down depending on context. It uses the "bold and warm" pairing as its own illustration. In a product launch, such a brand dials up boldness. In an incident response, it dials up warmth. In the skill's words, "Neither attribute disappears; the balance shifts."